**The `resolved_by` field on a spend limit increase request**

`resolved_by` is a field of the Claude API's `spend_limit_increase_request` object that names who approved or denied the request, and it can be null. The actor is either a user within the organization (`SpendLimitUserActor`) or a scoped Admin API key acting on the organization's behalf (`SpendLimitScopedAPIKeyActor`). For a user, `name` and `email_address` are null when the underlying account is unavailable or has been deleted. The `deleted` flag is true only for deleted accounts.